**Tool names for administering a geospatial workspace from Claude**

Users, connections, API access tokens, OAuth clients, named sources and data observatory subscriptions each have a tool named for them: `manage_users`, `manage_connections`, `manage_api_access_tokens`, `manage_oauth_clients`, `manage_named_sources` and `manage_data_observatory_subscriptions`. Alongside these sit `get_workspace_info`, `organize_projects`, `delete` and `admin_carto`. Together they make up ten of the 24 tools that the Claude marketplace shows for CARTO, "The Agentic GIS Platform".